`Invalid signature`, `Session does not exist` and `Permission denied` are the three common join errors that the Zoom plugin's video-sdk/web skill lists for the Zoom Video SDK for Web. `Invalid signature` means that the JWT, the server-generated signature used to join, is expired or malformed, and the fix is to generate a new signature. `Session does not exist` means that the host hasn't started yet, so the app shows a "waiting" message and retries. `Permission denied` means that the user denied camera or microphone access, and the app requests permission again.